Whenever a single choir director needs an extra connection in a rehearsal-planning app, the developer publishes a fresh version of the shared agent and reverts it afterward. The version history is filling with throwaway entries.

Claude Managed Agents (beta) makes this unnecessary. A session's `agent.tools` and `agent.mcp_servers` can be updated mid-session without creating a new agent version, provided the session is `idle` and has no open workflow run. The update may include permission policies and per-tool web settings such as domain filters. It is session-local: the director's conversation gets the new configuration, and the underlying agent is left exactly as it was saved. That also marks the limit of the technique. A change that every director should receive will not reach the agent through a session update, whether it concerns a tool, an MCP server, a permission policy or a web setting.